**Once a turn is finished, its reasoning is gone and free, isn't it?**

No. In a Claude Messages API conversation, you send earlier responses back with their thinking blocks, the blocks that hold Claude's reasoning ahead of each answer. Those earlier blocks stay in the conversation and count as input, so they take up context space alongside the visible messages. Which earlier blocks are kept depends on the model.

When a long conversation or agent run needs that room back, use thinking block clearing, the feature that frees the space taken by earlier thinking blocks. Keep in mind that thinking blocks are required when you return tool results.